**Q: What can I do with Managed Agents deployments from the Rust SDK? I assume it's the usual create, read, update, delete.**

It is close to that, except that deployments have no `delete` method. In the Anthropic Rust SDK, the beta accessor `client.beta().deployments()` has eight methods: `create`, `retrieve`, `update`, `list`, `archive`, `pause`, `run` and `unpause`.

- `create(DeploymentCreateParams)` calls `POST /v1/deployments`.
- `retrieve(DeploymentRetrieveParams)` calls `GET /v1/deployments/{deployment_id}`.
- `update(DeploymentUpdateParams)` calls `POST /v1/deployments/{deployment_id}`.
- `list(DeploymentListParams)` calls `GET /v1/deployments`.

The first three return `BetaManagedAgentsDeployment` when awaited, and `list` returns `Page<BetaManagedAgentsDeployment>`.